Two conditions together let a Claude Code subagent inherit one particular built-in tool: the subagent runs in the foreground, and the session has cross-session messaging enabled. When the subagent runs in the background instead, the filter that reduces built-in tools for background subagents takes the tool away. The tool governed by this pair of conditions is `ListAgents`.